Calling any endpoint under `/v1/organizations/federation_rules` in the Claude API takes an OAuth access token scoped to `org:admin`, since these endpoints do not accept Admin API keys. Such a token has two possible origins. It can come from a workload identity federation rule, or it can come from a login that requests the scope, which is done by running this command:

```
ant auth login --scope org:admin
```